# Running a Python Agent SDK query without filesystem settings

To keep the user, project and local settings files out of a run, a Python Agent SDK application passes an empty list as `setting_sources`:

```python
import asyncio
from claude_agent_sdk import query, ClaudeAgentOptions


async def main():
    async for message in query(
        prompt="Analyze this code",
        options=ClaudeAgentOptions(setting_sources=[]),
    ):
        print(message)


asyncio.run(main())
```

If those files still take effect, check the installed version: releases up to and including 0.1.59 treated `[]` like an unset option, and upgrading fixes that. TypeScript SDK users are unaffected. Managed policy, along with certain other inputs, continues to load whatever `setting_sources` contains.